**Reproduced bugs with no record**

Two gaps showed up when toml 0.10.2's `encoder.py` was ported to TypeScript twice. The rulebook-guided port, Translation A, carried over defects from the Python code with nothing a tool could search for to identify them as defects. The scratch port, Translation B, was written by an author who had to guess what to do with such bugs. Both observations served as the justification for a new marker, `BUG(port): <repro>`, put forward in the run1-toml difference report in Anthropic's code-migration-kit-with-claude-code repository.